Processing a command, connecting a large language model (LLM) and sending a reply all depend on a Zoom Team Chat chatbot learning that a user has addressed it. That can happen in two ways, through a slash command or through a direct message to the bot. Both cases reach the developer's server as the same webhook event, which the Team Chat webhook guide of the Zoom plugin (partner-built, in Anthropic's knowledge-work-plugins repository) identifies as `bot_notification`.